The `developer` and `user` roles are what you map groups to once single sign-on is turned on in a self-hosted Claude Managed Agents deployment. Together with reserving the server API key for administrators, this keeps callers in that deployment apart. A role's reach is limited, though. It governs only requests that the caller sends with their own token. Code run by an agent is able to call the server using any credential present in its sandbox.